Priya maintains an internal admin tool written in Rust. She has been assembling URLs by hand and parsing raw JSON to look after her organization's Claude setup in Slack, and each new endpoint means more glue code.

The Anthropic Rust SDK (anthropic-sdk-rust) already wraps these calls. Claude Tag organization resources are in beta, and the way in is `client.beta().organization().claude_tag()`. The methods beneath that accessor map to endpoints under `/v1/organizations/claude_tag/`. Every method takes one params struct named for the resource and the action, such as `BundleCreateParams`, and awaiting the call returns that method's type.

```rust
// params is a BundleCreateParams; awaiting returns BetaClaudeTagBundle
let bundle = client
    .beta()
    .organization()
    .claude_tag()
    .bundles()
    .create(params)
    .await;
```

Because these resources are beta, the chain starts with `beta()`, and the resource types have names beginning with `BetaClaudeTag`.